**Where to aim retries and per-turn effort**

Two Claude API techniques spend higher effort selectively. One runs everything at a low setting and repeats only the failures at a higher one. The other keeps routine user turns at the lower setting and raises effort for harder turns. Deciding where they apply starts with the list of tasks whose outcome differed between settings in an effort sweep, the pattern known as a mixed curve.